**"Testing & Development Environment" guide (Zoom plugin)**

"Testing & Development Environment" is a guide inside the Zoom plugin, a Claude plugin kept in the partner-built folder of Anthropic's knowledge-work-plugins GitHub repository. It explains how to set up development and testing environments for Zoom integrations. Four options are named in its overview: development app credentials kept separate from production, test accounts, local webhook testing tools and SDK sandbox modes. The guide lists two of the plugin's skills as needed: **general**, for app configuration, and **webhooks**, for webhook testing.